Helen, a product manager, turned off web fetching in Claude Code with `"deny": ["WebFetch"]`. Later she saw Claude read back a status page that it had published on claude.ai, and she wanted to approve such reads herself.

That page is an artifact, a page the Artifact tool publishes on claude.ai. A bare `WebFetch` deny or ask rule (the tool name with no `domain:` part) doesn't apply to Artifact tool reads in Claude Code v2.1.268 and later. A `domain:` rule does apply when it covers `claude.ai` or the `*.claudeusercontent.com` content host, for example `WebFetch(domain:claude.ai)` or `WebFetch(domain:*)`.

As a deny rule it blocks each artifact read; as an ask rule it prompts before each one. Helen wants a prompt, so she adds `WebFetch(domain:claude.ai)` as an ask rule. Whenever a rule blocks a read, the denial names that rule.